Real work involves adjusting, looping back, and changing course, and an educator's work with AI goes the same way. Someone might revise a prompt partway through a task or throw out part of an output. AI Fluency for K-12 Educators, a Claude Academy course, presents its four Ds (Delegation, Description, Discernment, Diligence) as competencies that unfold in this dynamic, course-correcting manner.